**Q: My plugin command runs a build script. If I echo a marker when the script fails, can the prompt branch on it and have Claude diagnose the failure?**

Yes, that is the error handling pattern in the command-development skill of the plugin-dev plugin (anthropics/claude-plugins-official). The example Claude Code slash command runs the script through inline bash with `BUILD_FAILED` as its fallback marker:

```markdown
---
description: Build with error handling
allowed-tools: Bash(*)
---

Execute build: !`bash ${CLAUDE_PLUGIN_ROOT}/scripts/build.sh 2>&1 || echo "BUILD_FAILED"`

If build succeeded:
Report success and output location
If build failed:
Analyze error output
Suggest likely causes
Provide troubleshooting steps
```

`${CLAUDE_PLUGIN_ROOT}` resolves to the plugin's absolute path. After a successful build, the command reports success and the output location. After a failed one, it analyzes the error output, suggests likely causes and provides troubleshooting steps.